**Q: A colleague told me that the Bio-Research plugin ships with UniProt for picking drug targets. Does it?**

Not as an included server. For the Drug targets category, the Bio-Research plugin in Anthropic's anthropics/knowledge-work-plugins repository includes Open Targets, which the plugin's README associates with "Drug target discovery and prioritization". UniProt does show up in the plugin's CONNECTORS.md, but in the list of other options for the category, next to STRING. The category's placeholder is `~~drug targets`, which plugin files use to stand for whatever drug target tool you connect. CONNECTORS.md states that any MCP server in a category works, so Open Targets is the included choice rather than the only possible one.